`enforced_spend_limit_reached` is the error code that the Claude Messages API adds when an organization reaches its monthly spend cap. It separates that case from a rate limit, since both return a 429 `rate_limit_error`. The code appears in `details`, inside the `error` object:

```json
{
  "type": "error",
  "error": {
    "type": "rate_limit_error",
    "message": "You have reached your API usage limits: ...",
    "details": { "error_code": "enforced_spend_limit_reached" }
  },
  "request_id": "req_018EeWyXxfu5pfWkrYcMdjWG"
}
```